**How to use traces when deciding how much access to give an agent**

When Anthropic introduced OpenTelemetry traces for the Claude Platform on October 14, 2026, it tied the feature to the question of trust. In Anthropic's words, "Trusting an agent with more access starts with tracing its model calls, tool use, and MCP server calls." The company's advice was to review an agent's traces and then widen its access as it proves reliable. The steps below apply that advice.

1. **Turn on trace export.** For an agent built on Claude Managed Agents or the Messages API, add a destination in the Claude Console. Anthropic SDKs export their traces automatically.
2. **Check what arrives.** With a destination in place, each agent turn, model call, and tool use reaches the observability tool as a standard OpenTelemetry trace. Latency, tokens, and IDs come with it.
3. **Review the traces.** Read through the calls the agent made to the model, the tools it used, and the MCP servers it called.
4. **Extend access on the evidence.** Following Anthropic's recommendation, grant broader access as the agent shows itself to be reliable.

The order matters in Anthropic's framing: tracing and review come first, and wider access follows.